A plugin's `updated_at` field in the Claude Enterprise Plugins API is not altered by `DELETE /v1/organizations/plugins/{plugin_id}/installation_settings/{target}`. Whether the call removes the organization-wide installation setting or a group's setting from an organization-owned plugin, the timestamp reads the same before and after. That makes `updated_at` unusable as a signal that such a setting was removed. The removal is recorded on the Compliance API Activity Feed.